Chidi's chat bot posted "Done:" followed by a rate-limit error, because his Python code treated every `success` result from the Claude Agent SDK as finished work.

The result message that ends the agent loop has to be read through both `subtype` and `is_error`. When the loop ends on a failed API request, the subtype is still `success`, `is_error` is true, and `result` holds error text, which can be empty.

```python
if message.subtype == "success" and message.is_error:
    print(f"Error: {message.result}")
elif message.subtype == "success":
    print(f"Done: {message.result}")
elif message.subtype == "error_max_turns":
    print(f"Hit turn limit. Resume session {message.session_id} to continue.")
elif message.subtype == "error_max_budget_usd":
    print("Hit budget limit.")
else:
    print(f"Stopped: {message.subtype}")
```

Here `message` is a `ResultMessage`. Plain `success` carries the final output, the two limit subtypes report the turn or budget limit, and the default branch catches the rest, such as `error_during_execution`. Only `success` has a `result` field. TypeScript uses the same subtypes.